**Bigdata.com plugin**

The Bigdata.com plugin is an entry in the Claude plugin marketplace on claude.com. Its listing describes it as the official Bigdata.com plugin. According to that listing, the plugin supplies three kinds of tools: financial research, analytics, and intelligence. The listing names Bigdata MCP as what powers these tools. Its one-line summary reads: "Official Bigdata.com plugin providing financial research, analytics, and intelligence tools powered by Bigdata MCP."